**Looking at a listed managed agent, how can I tell Anthropic's skills from our custom ones? And what shows up for MCP servers?**

Check each skill's `type`. In the example response of List Agents (`GET /v1/agents`, in the Claude API's Managed Agents beta), every entry in `skills` has `skill_id`, `type` and `version`:

```json
"skills": [
  {"skill_id": "xlsx", "type": "anthropic", "version": "1"},
  {"skill_id": "skill_011CZkZFNu9hAbo3jZPRgTmx", "type": "custom", "version": "2"}
]
```

The Anthropic skill has `"type": "anthropic"`, while the custom one has `"type": "custom"` and an ID prefixed with `skill_`. MCP servers appear in a separate `mcp_servers` array, whose entry has a `name`, `"type": "url"` and a `url`:

```json
{"name": "example-mcp", "type": "url", "url": "https://example-server.modelcontextprotocol.io/sse"}
```